**Per-user call history operations in the Zoom Phone API**

`phoneUserCallHistory`, `syncUserCallHistory` and `deleteUserCallHistory` are the Zoom Phone API's three operations on one user's call history. The first gets the history, the second syncs it, and the third deletes a user's call history identified by `callLogId`. The sync operation is a GET request. All three appear under Call Logs in the Phone reference of the partner-built Zoom plugin in Anthropic's knowledge-work-plugins repository.

```
GET    /phone/users/{userId}/call_history               phoneUserCallHistory
GET    /phone/users/{userId}/call_history/sync          syncUserCallHistory
DELETE /phone/users/{userId}/call_history/{callLogId}   deleteUserCallHistory
```